**Q: Earnings are tomorrow. What do I need set up to update my model with Claude?**

Three things need to be in place:

1. In Claude Cowork, attach the portfolio folder that contains your model. A typical folder holds the valuation model and the prior PM deck.
2. Enable the S&P Global connector, which Claude uses to pull the earnings release and call transcript.
3. Have the Claude for Excel and PowerPoint add-in installed, because the cell edits and slide builds happen there.

The folder and connector cover the cross-referencing in Cowork. The add-in covers the later steps, when you edit the workbook in Claude for Excel and build the meeting page in Claude for PowerPoint.